**Uncached input tokens and their recurring delay**

Uncached input tokens are the tokens of a Claude API request that are not read from the prompt cache. Each one adds to time to first token (TTFT), the wait before the response's first token arrives. The addition is not a one-time charge: it applies on every call that sends the token. A paragraph that goes out uncached in each call of a multi-call task lengthens TTFT on each of those calls.